Which rule applies, which account to act as, which organization, and where the identity token is stored: a pipeline running the Anthropic Terraform provider on the Claude API answers these four questions in one file, the federation profile. A fifth question, which workspace, arises only for a federation rule that spans several workspaces or all of them. The profile file answers it with its `workspace_id` setting.